A Claude request that succeeds in a platform's zero data retention (ZDR) workspace may belong to a customer whose ZDR Anthropic has already declined or withdrawn, even though the platform marked them as eligible. No error is guaranteed. Two signals fill that gap. One is a direct instruction from Anthropic to stop ZDR, which the platform follows regardless of status, since not every refusal shows there. The other is a scheduled check of the customer's `programs.efs.status` field (`Programs.Efs.Status` in C# and Go).